**Primary Owners and Claude data exports**

A Primary Owner on a Claude Team or Enterprise plan does not see the "Export data" button in their personal settings. This role uses a different route and gets a different result: from Organization settings > Data and privacy, the Primary Owner exports the whole organization's data. The personal "Export data" button is the path members use for their own chats, once an owner has allowed member exports.